While reviewing a colleague's pull request, Hannah notices that the response to a group deletion shows the same identifier twice, under two different keys. The new code reads the shorter key, and she wonders whether the choice matters.

It does. The code calls the Claude API's Delete RBAC Group endpoint, available to Claude Enterprise organizations only, which returns a `DeletedRBACGroup` object:

```json
{
  "id": "rbac_group_012rppKaSVsmTo6NqRDXQXNF",
  "rbac_group_id": "rbac_group_012rppKaSVsmTo6NqRDXQXNF",
  "type": "rbac_group_deleted"
}
```

In this object `id` is deprecated, and `rbac_group_id` is the field to use in its place. Because `id` always holds the same value as `rbac_group_id`, switching keys does not change what the code receives. Hannah asks her colleague to read `rbac_group_id` and to skip any logic that compares the two fields.